Over a year, the R&D lead at a coatings company has collected lab problems, project proposals and a few forms in which chemists described their inventions. She believes some of it could be patented, but she does not know which parts differ from what is already known or what testing remains.

The ip-innovation-harvesting skill, one of seven in Patsnap's Patsnap IP Plugin for Claude, is meant for turning real R&D problems, proposals or invention disclosures into patentable ideas. It keeps the facts the user supplies, compares them with prior art (what was already known earlier), and lists the differences and the experiments still needed.

Her chemists' material is the input. The list of differences shows where their work departs from prior art, and the list of experiments tells her what the lab still has to run.